Broader technical participation is the label that Anthropic's article "How to scale agentic coding across your engineering organization" gives to the use of agentic coding tools by product managers and designers. Product managers can explore codebase constraints when writing requirements, and designers can create working prototypes from mockups. The article says this doesn't replace engineering work but enables more informed collaboration across functions.